Client View and Component View are the two web views of the Zoom Meeting SDK, as described in the Meeting SDK triage intake of the Zoom plugin for Claude. Client View is the CDN option; it uses `ZoomMtg.*` and works with callbacks. Component View is the npm option; it works with promises and uses this call:

```
ZoomMtgEmbedded.createClient()
```